The admin role in a Claude Console organization is what you need to add or change an OpenTelemetry destination. A destination tells the Claude API which OTLP endpoint should receive spans and how to authenticate with it. The developer role also has access to destinations, but for viewing them; creating or editing one takes the admin role.